An engineer maintaining a garden-planning assistant heard that "assistant messages now cause errors" and began planning to strip every one from the app. The app has two kinds: sample Claude replies placed early in the conversation, and a half-written reply placed at the very end for Claude to complete.

Only the second kind is a problem. It is a prefill, a partial assistant message that Claude continues from. On the Claude API, Claude 4.6 and later models and Claude Mythos Preview reject a prefill on the last assistant turn with a 400 error. Assistant messages elsewhere in the conversation are not affected, so the sample replies can stay. Models earlier than Claude 4.6 continue to support prefills as well.

The engineer removes only the trailing partial reply. Model intelligence and instruction following have advanced enough that most uses of prefill no longer require it.